**Our fallback model loses the earlier reasoning. Which line of code do I blame in the write-up?** *I'm documenting a preserved-thinking migration on the Claude API, and the causes table wants a site for everything.*

That loss stays out of the causes table. Apart from the check that earlier turns are unchanged, the API runs a separate model check that decides whether the current model can read a `thinking` block at all. Sending a conversation to a model that cannot read its thinking produces `model_binding_mismatch`.

The migration report gives these cases their own section, "Reasoning lost by routing". List the conversations that were routed this way, note which turns were affected, and state the routing decision you recommend.